**Recommendations, comparisons and evaluation reports**

Recommendations, comparisons and evaluation are the three report types named in the tools of one Claude plugin. The first corresponds to `get_aws_marketplace_recommendations_report`, the second to `get_aws_marketplace_comparisons_report`, and the third to `get_aws_marketplace_evaluation_report`. Note that "evaluation" is singular in its tool name while the other two words are plural. These report tools belong to the AWS Marketplace plugin, listed in the Claude marketplace on claude.com.